Wanting Claude in his studio's Slack, a freelance designer opens `claude.ai/admin-settings/claude-tag`. He finds a page titled **Set up Claude Tag** with two buttons, **View setup guide** and **Go to chat**, and nowhere to begin configuring anything.

That page means the signed-in account can't run Claude Tag setup. What to do depends on the account:

- On a personal account (Free, Pro, Max, or Ultra), start a Team or Enterprise plan first.
- In a Team or Enterprise organization, ask an Owner to run setup.
- If the page shows a workspace switcher, the account also belongs to another Team or Enterprise organization. Switch to that organization and retry.

The designer is on Pro and sees no switcher, so his next step is a Team or Enterprise plan. **View setup guide** only leads to the written guide.